**Stable and beta twins in the Claude SDKs**

The rules shared by the Claude SDKs, as written in the anthropic-sdk-rust CLAUDE.md, describe stable and beta as parallel copies. That covers the generated types and the hand-written helpers over them. A contributor who changes one checks whether its stable or beta twin needs the same change. The ways to create a message are copies too, so behavior added to `create` usually belongs on the streaming, parsing and tool-runner entry points.